After a quiet weekend, a monitor at a locksmith-dispatch service flagged "no proof returned" as an error. Nothing had been added to the organization's Access Transparency log since Friday.

The monitor calls `GET /v1/compliance/transparency_log/consistency?from={size}` on the Compliance API's transparency log (beta), passing the tree size of a saved checkpoint, which is a signed statement covering all entries so far. When `from` equals the latest checkpoint's tree size, the endpoint returns the empty proof. That is the defined response, so an empty proof in this case is no reason to raise an error.

The monitor needs one more special case. If the checkpoint it holds has tree size 0, it should skip the request. Every log extends the empty log, so no consistency proof is needed, and the monitor adopts the latest checkpoint directly.